**Prompts disappeared from spans after one tracing option moved into code**

A Python service records prompts and responses in its Anthropic SDK spans through `ANTHROPIC_OPEN_TELEMETRY_TRACES_CONTENT_MODE=content`. Someone then chooses the tracer provider (the OpenTelemetry object that creates spans) in the client constructor, and the content stops appearing. The SDK does not blend code settings with environment settings, so the unstated content mode reverted to `metadata_only`. Restating it in code brings the content back:

```python
client = Anthropic(
    open_telemetry={"tracer_provider": provider, "traces": {"content_mode": "content"}}
)
```

The same reversion to defaults affects any nested key left out of `open_telemetry`.